**When a Workspace's human review setting can't be applied**

Sometimes a request to the Claude API's beta Organization API asks for a human review setting that the Workspace cannot take. In that case nothing is changed by the request, and the API answers with HTTP status 400. The next step is found in the error's `message`, which explains what to do instead. This failure carries the code `human_review_not_available`, with details typed as `BetaHumanReviewNotAvailableErrorDetails`.